**Decision guide: Zoom's Device flow or Chatbot flow**

Zoom supports four OAuth 2.0 flows. Two of them fit narrow situations, and the OAuth flows guide in the partner-built Zoom plugin (anthropics/knowledge-work-plugins repository) describes when each applies.

**Is the app a Team Chat bot?** Choose Client Authorization, also called the Chatbot flow, only if it is, and if the app needs the `imchat:bot` scope. Its grant type is `client_credentials`. The guide describes it as simpler than Server-to-Server OAuth, which is Zoom's flow for backend automation on your own account. Choosing it means the following:

- The required credentials are a Client ID and a Client Secret.
- Each access token is valid for 1 hour.
- Zoom issues no refresh token, so the app asks for a fresh access token whenever the old one expires.

**Does the app run on a TV, kiosk or other device with no browser?** Choose the Device Authorization Flow, in which a user grants permission from a separate phone or computer. Choosing it means the following:

- The flow must be switched on in the app's settings through the "Use App on Device" feature flag.
- The guide's implementation has three steps: request a device code, show the user a user code and verification URL, and poll the token endpoint until the user authorizes.

The two flows also differ in who takes part. The Chatbot flow is two-legged, meaning the app acts on its own. The Device flow is three-legged, meaning a user authorizes the app.